# Questions and answers: the Claude Team plan for scientists in the physical sciences

**What astronomy work does Anthropic list for the plan?**
Anthropic's example is a map of the full sky in ultraviolet. It is built by combining and calibrating observations from different space telescopes, and statistical techniques fill in the regions where data is missing.

**How is materials discovery described?**
The workflow starts from the target properties and works backward to candidate structures. The candidates are validated with first-principles simulations and then screened for what can be synthesized.

**What is the claim about quantum computing?**
According to Anthropic, Claude rewrites fault-tolerant quantum circuits and verifies the changes. Anthropic says that, as a result, work that used to take specialists months per circuit can run largely on its own.

**Can theory be tested against computation?**
Anthropic lists running numerical experiments, comparing the results with theoretical predictions, and generating publication-ready figures.

**How far does the compute scale, and how are results supported?**
Anthropic says that Claude scales compute from a laptop to hundreds of GPUs on demand, generates and tests hypotheses, writes code, and runs analyses on the researcher's data. It also says that Claude cites its sources, shows the math behind results, and pushes back when the evidence doesn't support a claim, and that a group's research data stays its own.

**Is there funding for long projects?**
AI for Science, Anthropic's grant program for ambitious research, pays for months of sustained work through extra usage credits. Anthropic says that hundreds of projects across institutions and scientific domains have been backed so far.